To find out with code how many distinct Claude Cowork sessions each user started on a given day, how many messages they sent, or how many tool actions and dispatch turns (autonomous background work) were recorded, an organization needs per-user figures aggregated by day. Skill and connector invocations come in the same form, each as a total and as a distinct count. All of these come from the Analytics API, which only Enterprise plan organizations can use.